**Anthropic Ruby SDK: how do I hand the client one particular API key?**

Pass it with the `api_key:` keyword when you construct the client:

```ruby
require "anthropic"

client = Anthropic::Client.new(api_key: "your-api-key")
```

Reserve this form for situations where you must inject a specific key. It is the exception, whether you are writing Claude Managed Agents code or setting up a client on your own machine. The default is `Anthropic::Client.new` with no arguments, which looks to the environment for `ANTHROPIC_API_KEY`, `ANTHROPIC_AUTH_TOKEN`, or an `ant auth login` profile. For local development that argument-free version is preferred, because it keeps a key from being hardcoded in your Ruby files.